A game studio generates quest dialogue and puzzle logic through Amazon Bedrock (bedrock-runtime). Banter needs little deliberation while puzzles need plenty, and the tools programmer wants to know which models can judge that difference themselves.

The feature is adaptive thinking: Claude chooses for each request whether to think and how long. On bedrock-runtime, it is offered through the Messages API for Claude Fable 5.2, Fable 5.1 and Fable 5; Claude Mythos 5.2 and Mythos 5.1; Claude Opus 5.6, Opus 5.5, Opus 5, Opus 4.8, Opus 4.7 and Opus 4.6; Claude Sonnet 5.6, Sonnet 5.5, Sonnet 5 and Sonnet 4.6; and Claude Haiku 5.5.

Claude Mythos 5 is not among them, though it appears on the separate Amazon Bedrock list. The programmer chooses a supported model and sets `thinking` to `{"type": "adaptive"}`.